**Giving Claude server data without a tool call**

An application connected to a Model Context Protocol (MCP) server sometimes wants Claude to have a piece of information from the start. Offering a tool and waiting for the model to call it is one route. The more efficient route is to place the server's data straight into the prompt. The MCP feature built for this is the resource: the server exposes the data as a resource, and the application includes it in what it sends to the AI model.